Nobody at the escape-room franchise has ever run a certificate authority (CA), and its only backend developer doesn't want to learn on the project that links Claude to the puzzle-reset checklist tool. She is looking for the arrangement that leaves her the fewest certificate chores.

Among the certificate options for MCP tunnels in Claude Enterprise, the setup token leaves the most to the tunnel stack's setup component. That component creates and adds the CA, and it issues and renews the server certificate. The CA key is in the deployment.

This option suits her as long as the deployment can be given a setup token and access to `api.anthropic.com`, the CA key may live in the deployment, she isn't using `kubectl apply` or Kustomize, and no clusters need to share a CA. She still has to replace the CA before it expires.